**Q: Experienced Kotlin dev here. How does the MCP weather example map the National Weather Service JSON to types, and what does it do about defaults?**

The Model Context Protocol (MCP) Kotlin weather tutorial models each National Weather Service API response as `@Serializable` data classes, including `PointsResponse`, `ForecastPeriod`, `AlertsResponse` and `AlertProperties`. Responses from its Ktor `HttpClient` are decoded with `.body<T>()`. Individual value fields are nullable and default to `null`, while list fields default to `emptyList()`:

```kotlin
@Serializable
data class AlertsResponse(val features: List<AlertFeature> = emptyList())

@Serializable
data class AlertFeature(val properties: AlertProperties)

@Serializable
data class AlertProperties(
    val event: String? = null,
    val areaDesc: String? = null,
    val severity: String? = null,
    val status: String? = null,
    val headline: String? = null,
)
```

Inside the `HttpClient.getAlerts(state)` extension, decoding looks like this:

```kotlin
val alerts = this.get("/alerts/active/area/${state.uppercase()}").body<AlertsResponse>()
```

The nested `properties` objects have no default.